Four vendors at a meetup compare notes on letting customers go without data retention, and each situation turns out to differ.

Claude Platform has a path where end customers apply to Anthropic for zero data retention (ZDR) from an enrollment link, but it isn't the starting point for everyone. The real-estate listing vendor checks and marks eligible customers itself, so it follows that route instead. The photo-tagging vendor's end users can't direct or prompt the model, so it should first read Anthropic's guidance for that case. The payroll vendor uses a cloud platform, which also has guidance to read first. The legal-intake vendor has a customer that wants Enterprise Frontier Safeguards as well: that customer gets ZDR through the application path and is onboarded to Enterprise Frontier Safeguards through a separate process.